During a planning meeting at a ticket-resale startup, the CTO asks a simple question: what did the most recent automated pass over our agent sessions cost? The developer who runs the company's self-hosted Claude Managed Agents server starts guessing from session counts on a notepad.

No guess is needed. The automated pass is a risk detection check, and its cost is displayed on the **Risk detection** page, where administrators can see it. The figure shown belongs to the last completed check, so a check that is still under way is not the one being reported. An administrator can open the page and read the number out. One caution helps in interpreting it: the first check covers sessions from the last 28 days, while later daily checks cover new and changed sessions since the last check.